Tunnel tokens and certificates in a Claude Enterprise MCP (Model Context Protocol) tunnel have expiry dates, and those dates should be tracked. Expiry is unrelated to staffing: a token remains valid after the person who created or deployed it leaves. The cleanup differs by token type. Replace any connect token that the person handled. For a setup token, have an Owner revoke it, and afterward check the tunnel's certificate authorities (CAs).